**Structured output on a threaded Claude conversation**

A developer who wants structured output from a long conversation doesn't have to hand-write `thread` requests to use message threads (beta), which let each request carry only new messages. Structured output, streamed turns and a tool runner on the thread are all offered by one object, along with `append`, `update`, `fork` and `params`. That object is Anthropic's SDK message thread helper. Method spellings vary, yet Java, Ruby, Go, PHP, C#, TypeScript and Python releases that include it act alike, while Rust has no helper.